**Walkthrough: a Skillfully simulation in campus recruiting**

Skillfully builds AI-powered job simulations on Claude. This walkthrough follows the parts of its platform, as described in Anthropic's case study, through a campus recruiting use like the one Bloomberg makes of it.

1. **The simulation is designed.** The first of Skillfully's two core components is a backend for designing and deploying customizable simulations. Skillfully's "Lego LLM" infrastructure has multiple AI models act in concert to produce a seamless simulated experience, with no additional model training. CEO Brett Waikart said that with Claude and Lego LLM the company can create just about anything employers ask for, adding that "it's just like building with Legos."

2. **Students try the role early.** Employers such as Bloomberg use Skillfully for campus recruiting at HBCUs (historically Black colleges and universities) and other diverse institutions. Candidates are given access to job simulations before recruiting events, so they can experience potential roles firsthand.

3. **Behavior is scored.** The second core component is an assessment engine. It evaluates candidate behavior and generates objective proficiency scores.

4. **Students get feedback.** Those who take part receive constructive feedback, and the process helps surface talent that resume screening might miss.

Skillfully's roadmap in the case study went further on feedback. It included a larger role for Claude in personalized feedback and coaching on candidates' strengths and growth areas, along with new automations to help employers offer a brand-positive candidate experience at a global scale.